Which edit buttons should be grayed out? A developer at an esports league is designing an internal screen where staff adjust the hosts that Claude may reach from Slack, and she wants no button that can never work.

The screen sits on the Claude Tag API (beta, Claude Enterprise organizations only), where each rule is a domain entry in a Claude Tag Bundle. Two restrictions shape the design. The first applies to whole organizations: some can't add or update entries, and those that store data outside the US are among them. The second applies to single Bundles: some change only in claude.ai, including the Bundle that an on-call setup attaches. Both examples belong to larger groups, so the screen shouldn't treat them as the only cases. For a Bundle of the second kind, the screen can send staff to claude.ai.